**What are my options for making Claude Tag stop responding in Slack, short of uninstalling it?**

There are six ways, and uninstalling is only the last. From quietest to most complete:

1. Ask Claude to stay quiet in a thread.
2. Remove it from the channel with `/remove @Claude`.
3. Turn off the switch for the scope (a channel, a workspace, or the whole organization).
4. Remove the channel's scope.
5. Delete the bundle, which revokes its credentials.
6. Uninstall the app.

The first three delete no data, while the last three each delete something different. If the goal is to keep Claude Tag out of channels by name ahead of time, add a blocked channel pattern instead.